**Replacement rule for a `failed` result (Claude API async tools)**

The replacement rule covers the case where an application ends an async tool call with a `failed` result and no response from Claude comes after the call's last result in `messages`. Because one message can contain just one result for each call, the `failed` result takes the place of that last result instead of sitting beside it. Extra care applies when the old block is a progress update, a running result that carried partial output. That output has to be carried into the `failed` result, or it is lost.